A Windows user who picks a microphone to dictate a message in Claude Desktop on third-party (3P) may see Windows ask for camera permission for Claude. That prompt can appear because an administrator has enabled camera and microphone access for live artifacts, Claude's interactive pages saved on the device. On Windows, the camera becomes usable only at the first app start after the setting arrives, and it stays unusable while the Enterprise Admin Console option **Keep only your organization ID and restrictions on disk** is on. The key responsible is `artifactsDeviceAccessEnabled`, which needs version 20.3155.0 or later.